"Delete everything she made, today," says the ticket about a departing sysadmin at a veterinary clinic chain. Among the things she made are the credentials behind two jobs: one lists staff in the chain's Claude Enterprise organization, and the other maintains its groups.

The concern is sound. Those credentials are Admin API keys, and a key's secret still works for anyone holding a copy, even after its creator has left the organization. Deleting them is the last step, though, since both jobs still authenticate with them. The order for offboarding someone who created Admin API keys is:

1. Create replacement keys.
2. Switch each integration to its replacement.
3. Delete the old keys.

Deletion happens in the **Keys** section of the API settings page in claude.ai, or on the API keys page of admin.claude.com. Waiting is no substitute, because a key created in claude.ai does not expire.